**How to Ask Claude Code Setup for Recommendations**

The Claude Code Setup plugin, available from the Claude marketplace on claude.com, includes an automation recommender: the feature that studies a codebase and suggests Claude Code automations for it. The recommender is started with a prompt written in ordinary language.

**Step 1. Invoke the recommender.** The plugin's listing offers these prompts as examples:

- "recommend automations for this project"
- "help me set up Claude Code"
- "what hooks should I use?"

**Step 2. Let the plugin analyze the codebase.** No edits to your project result from this step. Claude Code Setup works in read-only mode, so it gives advice without changing your files.

**Step 3. Read the short list.** The plugin surfaces the top 1-2 highest-value recommendations per category. There are five categories to look through: hooks, slash commands, subagents, skills and MCP servers.

**Step 4. Go deeper on one category.** When one or two suggestions are too few, name the type of automation that interests you. A prompt such as "what MCP servers should I use?" returns an expanded list of 3-5 options.

The wording of the prompt determines the length of the answer. A request about the whole project yields the short selection of 1-2 items in each category, and a request for one specific type yields the longer list of 3-5.